**More of my batched Claude requests expired this week than usual, and I haven't changed my code. What could cause that?**

Slower processing is a plausible cause. The Message Batches API might slow processing down based on current demand and on your own request volume, and when that happens you might see more requests expiring at the 24-hour mark, the deadline for a batch to complete. Rate limits are a separate constraint to keep in mind, and they apply in two places: to the HTTP requests you make to the Batches API, and to the number of requests within a batch that are waiting to be processed. Packing many Messages requests into one HTTP call doesn't exempt them from the second limit.